**I heard Claude's Operations plugin is basically just a process documentation tool. Is that all that comes with it?**

No, process documentation is only one part. The Operations plugin in the Claude plugin marketplace includes these skills:

- `capacity-plan`, for workload analysis and utilization forecasting
- `change-request`, for change management requests with impact analysis and a rollback plan
- `compliance-tracking`, for compliance requirements and audit readiness
- `process-doc`, for documenting a business process
- `process-optimization`, for analyzing and improving business processes
- `risk-assessment`, for identifying, assessing, and mitigating operational risks

Documentation is the job of `process-doc`. The other five skills in this list deal with capacity, changes, compliance, process improvement, and operational risk.